Browser actions stopped prompting for approval in auto and bypass mode for some Claude Code users in VS Code on December 16, 2026. The reason was that those actions now obeyed whatever permission mode the session was in. Version 2.1.349 applied this to Claude in Chrome, on the condition that Claude in Chrome was enabled by default.